A university's research computing team moved well over a hundred plugins into a shared Claude configuration for Slack. Their change report shows exactly 100 additions.

The shared configuration is a Claude Tag Bundle, and the report draws on the Activity Feed event `ccr_agent_proxy_profile_updated`. That event sets `plugin_ids_incomplete` to `true` whenever `plugin_ids_added` or `plugin_ids_removed` might be missing plugins. Here a list was cut at its 100-plugin cap.

Other situations raise the same flag. One is the removal of a Bundle entry that wasn't a valid plugin ID. Another is an organization that uses a customer-managed encryption key or couldn't be checked for one, and then both lists may come back empty.

The report should label flagged events as possibly partial and read the Bundle's plugin list for the current state. The Claude Tag API is in beta and open to Claude Enterprise organizations only.